**Q: New to this. What do I put in the prompt so Claude writes a decent description of one node in my knowledge graph?**

Supply the entity's name and type, the source excerpts that mention it, and its known relations in the graph. Then request three outputs: a factual summary of 2-3 paragraphs synthesized from the excerpts, 3-5 atomic key facts that each trace back to the sources, and a time range. The Claude Cookbook knowledge graph guide sends this template to `claude-sonnet-5-5` from Python:

```python
SUMMARIZE_PROMPT = """Generate a knowledge-graph profile for this entity.
Entity: {name} ({etype})
Source excerpts mentioning this entity:
{excerpts}
Known relations in the graph:
{relations}
Write a 2-3 paragraph factual summary synthesized from the excerpts, resolving any contradictions by preferring the most specific claim. Include 3-5 atomic key facts, each traceable to the sources. For the time range, use YYYY or YYYY-MM format, or "unknown"/"ongoing" where appropriate. Do not invent facts not supported by the excerpts."""
```

Fill the four placeholders with `.format(...)` for each entity.